`connectWebSocket`, in the WebSocket example of the Zoom plugin's guide "Retrieve Meeting Details and Subscribe to Events", registers four handlers on the connection: `open`, `message`, `close` and `error`. The `message` handler parses incoming data with `JSON.parse`. The `close` handler schedules `connectWebSocket` again after 5000 milliseconds, or 5 seconds. Each run of `connectWebSocket` fetches an access token again before connecting.

```javascript
ws.on('open', () => {
  console.log('✅ WebSocket connection established');
});

ws.on('message', (data) => {
  const event = JSON.parse(data);
  handleWebSocketEvent(event);
});

ws.on('close', () => {
  console.log('❌ WebSocket connection closed. Reconnecting...');
  setTimeout(connectWebSocket, 5000);
});

ws.on('error', (error) => {
  console.error('WebSocket error:', error);
});
```